**Worked Example: Planning a Team Chat Slash-Command Bot with Zoom Rivet**

Suppose a developer using the Zoom plugin for Claude wants a Zoom Team Chat bot that answers slash commands and adds data from the Team Chat data API. The plugin's `rivet-sdk` skill lists this as one of its scenarios for Zoom Rivet, a Node.js server framework, alongside others such as a backend where Users, Meetings, Team Chat and Phone modules share one process.

**Is Rivet the right fit?** The developer wants a Node.js server that handles Zoom auth, webhooks and API calls together with minimal glue code, which is the condition under which the skill tells Claude to use Rivet. Had the developer needed only direct API calls from an existing backend, Claude would chain with the `rest-api` skill instead.

**Setting up.** Following the skill's lifecycle pattern, the developer first selects modules and gives each one an auth model; the options are Client Credentials, User OAuth, S2S OAuth and Video SDK JWT. Next comes instantiating the client or clients with credentials, a webhook secret and a per-module port.

**Writing the logic.** Event handlers are registered through `webEventConsumer.event(...)` or shortcuts, and calls to Zoom's API are made through `client.endpoints.*`.

**When the focus shifts.** If the developer's attention turns to Team Chat app cards or command behavior, Claude chains with the `team-chat` skill. A request to embed the Meeting SDK or Video SDK client runtime would be routed to `meeting-sdk` or `video-sdk`.